Before citing a paper, a writer may want to know whether it has been retracted, corrected or made the subject of an expression of concern. Data from Crossref / Retraction Watch can answer that question for one citation at a time. In Scholar Sidekick, the Claude marketplace plugin for resolving, formatting and checking scholarly references, the tool that surfaces these notices is `checkRetraction`.